**If I remove the riv2025-long-horizon-coding-agent-demo infrastructure completely, I lose the files on EFS, so I should back up before destroying anything. Have I got the order right?**

Yes. The infrastructure README in this archived Anthropic repository warns that a full cleanup deletes all data, and the backup is the first of its three steps, to be done if needed:

```bash
# 1. Backup EFS if needed
aws backup start-backup-job \
  --backup-vault-name <VaultName> \
  --resource-arn <EfsArn>

# 2. Destroy stack
cdk destroy
```

Step three is manual cleanup, again only if needed: empty the ECR repository that stores the container images, and delete the EFS file system by hand if it has a RETAIN policy.